Does letting Claude rewrite scene files change how caching should be set up? The developer of a screenwriting app asks this after learning that switching web lookups on and off throws away cached content.

On the Claude API, the text editor tool is a standard client tool, unlike server tools such as web search, and it has no special interaction with prompt caching. The app needs no editor-specific setup, only the general rules for tools.

Prompt caching reuses an unchanged request prefix. Putting `cache_control: {"type": "ephemeral"}` on the last tool in the `tools` array caches all definitions from the first tool through that one, the text editor included. Modifying tool definitions invalidates the entire cache: tools, system and messages. Changing `tool_choice` invalidates the messages cache, so if the app varies it mid-conversation, breakpoints are best placed before the variation point.